**Triage table: correct answers marked wrong in a Claude API eval**

When a failing row looks right to a human reader, suspect the grader, the function that scores each output. The cases below come from an imagined eval of an inventory assistant, and each maps to one of three grader defects.

| Prompt | Model output | Grader rule | Defect |
|---|---|---|---|
| "How many units are in stock?" | "There are 1,200 units in stock." | Equals `1200` | Too rigid |
| "What is the average order size?" | `4.0` | Equals `4` | Too rigid |
| "List at least two suppliers." | Two suppliers | Passes only on more than two | Disagrees with the prompt |
| "Find the reorder date." | Correct date from the orders tool | Must call the stock tool first | Grades the path |

**Too rigid.** Exact and substring graders trip on thousands separators, units, wrapping sentences, whitespace, casing, markdown fences and number formats. Normalise the expected value and the output alike, or accept a small set of equivalent forms.

**Disagrees with the prompt.** The grader has to reward what was asked. Reading "at least" as "strictly more" punishes a model that obeyed. The drift also takes a quieter form: the prompt asks for an explanation, the grader checks only the number, and the requested explanation goes unscored.

**Grades the path.** Demanding a particular tool-call sequence, phrasing or intermediate step fails a model that reached the answer by another valid route. Rewrite the rule to verify that the date is correct and appropriately grounded, without prescribing how it was found.